**After provisioning an MCP tunnel with programmatic access, I always clean up bootstrap credentials. Where do I revoke the federation token that setup used?**

You don't need to revoke it. In the programmatic-access Docker Compose install of MCP tunnels (a research preview on Claude Platform), the setup component authenticates through Workload Identity Federation, which relies on an OIDC token from your host's identity provider. Workload Identity Federation tokens are short-lived, lasting 1 hour by default, and they expire automatically. When setup has finished, no revocation step remains for them.

The short lifetime does matter later. If you re-run the setup component to rotate the tunnel token, mint a fresh OIDC JWT for `ANTHROPIC_IDENTITY_TOKEN` first, since the one from the install will have expired.